`_request_id` is where the Python and TypeScript SDKs put the Claude API request ID on top-level response objects after a successful call. Rust offers it at the same level as `request_id()`. In C#, Go, Java, and PHP the ID comes from the raw-response accessors, and in Ruby from middleware. A Python example:

```python
client = anthropic.Anthropic()

message = client.messages.create(
    model="claude-sonnet-5",
    max_tokens=1024,
    messages=[{"role": "user", "content": "Hello, Claude"}],
)
print(f"Request ID: {message._request_id}")
```